The Browser Use Demo is described in the Claude Quickstarts README (GitHub repository anthropics/claude-quickstarts) as a complete reference implementation for browser automation powered by Claude. It demonstrates how to give Claude four abilities: navigating websites, inspecting and interacting with DOM elements (the elements that make up a web page), extracting content, and filling forms. These run through a custom browser tool backed by Playwright.